Removing a Code Artifact for good, every version included, takes one request in the Claude Compliance API. There is no way to reverse it afterward, because the deletion is permanent and destructive. The caller places the Artifact's identifier, `artifact_id`, at the end of the path:

```
DELETE /v1/compliance/apps/code/artifacts/{artifact_id}
```

The Compliance API lists this request among its Apps endpoints under the name "Delete Code Artifact".